**Which Claude API endpoint shows how many tokens my whole organization is using?**

*I can count tokens per response, but I want one view across all our teams. Is there an endpoint for that?*

For Claude Console organizations, `/v1/organizations/usage_report/messages` does this. It is the usage endpoint of the legacy Usage and Cost API, and it tracks token consumption across the entire organization, with detailed breakdowns by model, workspace and service tier. It belongs to the Admin API, so a key scoped to a single workspace won't work; use a Console Admin API key or another Admin API credential. Claude Enterprise organizations can't call it. If you are starting a new integration, Anthropic points you to the Usage and Cost Analytics API, which is in beta.